An analyst who follows the enterprise software market in Asia is drafting a client briefing. She wants to know where Anthropic first let local firms sell its AI to their own customers, and how many firms were involved at the start.

The answer is the reseller program for the Claude Partner Network, the network Anthropic built to help partners develop a Claude practice and to help customers find qualified partners. Anthropic announced that the program was launching in two countries, Japan and Korea, with nine initial partners: five in Japan and four in Korea. Under the program, a reseller sells Claude to its customers and holds the commercial relationship with them. For her briefing, the analyst can describe Japan and Korea as the starting markets, since Anthropic also said it would add more partners and countries.